An HR content editor corrected a typo-ridden onboarding skill by overwriting the file on the server. Colleagues who had Word open all day kept getting the old version, and the monitoring dashboard showed nothing wrong.

The company runs Claude for M365 on a third-party platform, and its bootstrap endpoint lists the skill in the `skills` array with a `url` and a `sha256`, the SHA-256 of the file. Nobody updated that value. When a file is changed or removed and its `sha256` stays as it was, panes already holding the skill don't notice. Each one keeps the copy that matched the `sha256` and sends no warning log record until the pane loads again.

The publishing routine should update the `sha256` in the bootstrap response whenever the file changes. This matters for fresh panes too, since the add-in refuses a downloaded file that doesn't match.